# Steps 6 to 9 of an overnight report run, in order

In Anthropic's Claude for Manufacturing plugin, Chain 3 runs the `daily-production-report` skill overnight so that the report exists before the morning meeting; the trigger belongs to the host, not the plugin. After freshness, output, OEE (overall equipment effectiveness), downtime and pricing are done, four steps follow.

**Step 6: movers.** The skill compares the day with earlier ones. Within Chain 3 the history is the set of stored day records that `morning-plant-pulse` hands over. A standalone run relies solely on earlier days covered by the exports it was given, and says so. Neither route draws on a prior report page.

**Step 7: breakdown diagnoses.** Records from the `breakdown-diagnosis` skill append untransformed to the downtime log and the exceptions. By contract, an ongoing outage carries a null duration instead of zero, a safety flag opens with its `safety_reason`, and an advisory cause appears as proposed, not established, next to its `technician_step`. Wherever `source_system` is `breakdown_diagnosis`, `safety_flagged` is checked first. True puts the record at the head of the report, after the lockout lines and above the minutes and frequency rankings. False makes it an ordinary row. An absent value blocks it and is never treated as false.

**Step 8: exceptions.** Candidates are routed by their `data-consolidate` mismatch class number, judged from each record's type and dates rather than a familiar part number. Classes 1 to 5 and class 8 are exceptions or problems. Class 7, a date-window gap, is a coverage line in the freshness banner. Class 6, one-sided records, is "Checked, nothing wrong" unless `contradicted_by` is present, which makes the record an exception labelled one-sided and contradicted.

**Step 9: moves.** Each significant exception gets a drafted reschedule or changeover move for the scheduler, covering what it displaces, what still misses its date, and what was and was not checked. It is never applied.